**Q: I'd love to skip a database for webhook subscriptions on my MCP server. What actually happens when the process restarts?**

You can skip it if the TTLs you grant are short. The SDK guidance in SEP-3415, the MCP Events Extension (created 2026-10-05), says in-memory state is then sufficient and no external storage is required.

A restart loses every webhook subscription. Clients resubscribe on their next refresh cycle and pass their last persisted cursor, the position they had reached. For event types backed by a durable upstream, delivery resumes without gaps. Emit-only event types, which have no upstream feed to query by cursor, lose the events that occurred during the outage.

The trade is deliberate: a short TTL plus refresh substitutes for durable subscription storage. Servers granting long or no-expiry TTLs MUST persist subscriptions.